**Finding the right Organization in a Common Room workspace**

A partially matched company needs the user's confirmation before any research continues, and a partial match is attempted only after an exact one finds nothing. Either the domain in `companyWebsite` or the name in `companyName` can identify the Organization. The account may sit outside the user's own segments (My Segments), so the lookup spans the entire workspace, and Claude tells the user when the record falls outside them. These rules make up Step 2, "Look Up the Account", of the `account-research` skill in the Common Room plugin.